`client.beta.sessions.events.stream` opens the event stream of a Claude Managed Agents session and is used as a context manager in the Anthropic Python SDK's beta surface. Inside the `with` block, `client.beta.sessions.events.send` posts a `user.message` event whose `content` is a list of text blocks. The code then iterates over `stream` to receive the session's events.

```python
question = "List every note tagged 'todo'."
with client.beta.sessions.events.stream(session.id) as stream:
    client.beta.sessions.events.send(
        session_id=session.id,
        events=[{"type": "user.message", "content": [{"type": "text", "text": question}]}],
    )
    for ev in stream:
        if ev.type == "session.status_idle" and ev.stop_reason and ev.stop_reason.type == "end_turn":
            break
```